`PreToolUse` hooks and permission rules are the two ways to cut down repeated permission prompts from subagents in the Claude Agent SDK. When an application spawns several subagents, each may ask separately for permission for its own tool calls. A `PreToolUse` hook can auto-approve specific tools, and permission rules are inherited by subagents from the parent conversation. This Python hook approves `Write` and `Edit` calls:

```python
async def auto_approve(input_data, tool_use_id, context):
    return {
        "hookSpecificOutput": {
            "hookEventName": input_data["hook_event_name"],
            "permissionDecision": "allow",
        }
    }

options = ClaudeAgentOptions(
    hooks={"PreToolUse": [HookMatcher(matcher="Write|Edit", hooks=[auto_approve])]}
)
```